Storing a Zoom AI Companion summary and delivering it to participants takes four steps in the Zoom plugin's example (anthropics/knowledge-work-plugins): catch the `meeting.ended` webhook, wait, fetch the summary using the meeting's UUID, then save and send it. The wait is 60000 ms, although the example warns that processing time varies and allows a webhook instead. The plugin calls this sequence the Post-Meeting Summary Pipeline.

```javascript
webhooks.on('meeting.ended', async (meeting) => {
  // 2. Wait for transcript to be ready (or use webhook)
  await delay(60000); // Processing time varies
  const summary = await getMeetingSummary(meeting.uuid);
  await saveSummaryToDatabase(summary);
  await sendSummaryToParticipants(meeting.participants, summary);
});
```